**`progressToken` in `notifications/progress`**

`progressToken` is a required field in the params of a Model Context Protocol (MCP) `notifications/progress` notification, specification version 2026-07-28. It holds the progress token that was given in the initial request. Its job is to associate the notification with the request that is proceeding. The field has the type `ProgressToken`; in these params its value is `"oivaizmir"`.

```json
{
  "progressToken": "oivaizmir",
  "progress": 50,
  "total": 100,
  "message": "Reticulating splines..."
}
```